**A form that validates against the wrong number**

The admin panel of a property-management assistant lets staff enter a new spending limit for a stalled job. Its validation rule is "must exceed the previous limit". Staff enter $10.20 for a job capped at $10.00, yet the job has already consumed $10.40.

For a Claude Managed Agents session idle at `stop_reason: budget_reached`, the old cap is not the reference point. The new budget may be higher or lower than the old cap; what counts is that it is above the consumed list cost, the spend the platform has tracked for the session. The form should therefore compare against `list_cost` from the `session.usage` event, or the same total in the session object's `usage` field. Here $10.20 falls short, while "1500" qualifies, since budget amounts are in cents. An accepted update resumes the paused work automatically, as does removing the cap with `"budget": null`.